Sending one lengthy user guide along with each of several prompts is simple to set up for prompt caching in Python. The guide goes in a `system` text block flagged with `cache_control`, and every request in the batch reuses those blocks unchanged, which makes best-effort cache hits more likely. Entries are built from `Request` and `MessageCreateParamsNonStreaming`, then submitted to Claude's Message Batches API with `client.messages.batches.create`.

```python
import anthropic
from anthropic.types.message_create_params import MessageCreateParamsNonStreaming
from anthropic.types.messages.batch_create_params import Request

client = anthropic.Anthropic()

prompts = {
    "setup-steps": "List the setup steps.",
    "glossary": "Write a glossary of key terms.",
}

message_batch = client.messages.batches.create(
    requests=[
        Request(
            custom_id=custom_id,
            params=MessageCreateParamsNonStreaming(
                model="claude-opus-5-6",
                max_tokens=1024,
                system=[
                    {"type": "text", "text": "You explain product manuals.\n"},
                    {
                        "type": "text",
                        "text": "<the entire user guide>",
                        "cache_control": {"type": "ephemeral"},
                    },
                ],
                messages=[{"role": "user", "content": prompt}],
            ),
        )
        for custom_id, prompt in prompts.items()
    ]
)
```